Armanino's first AI-powered product built with Claude was a tool that auditors use to request documents from clients. It went from idea to live production in two weeks. Anthropic's case study on the accounting firm says its product and engineering team found Claude easy to use, which let them build, test and deploy new capabilities quickly.